"Scale impact" is Step 3 of Anthropic's Enterprise AI Transformation Guide and appears as Chapter 04. It deals with the move from successful AI pilots to enterprise-wide transformation. The chapter names three requirements for that move: structured training programs, dedicated centers of excellence (specialized teams that sustain and expand AI capabilities), and governance that scales with adoption.